**The `timestamp` field on `SDKAssistantMessage`**

`timestamp` is an optional ISO 8601 string on TypeScript Agent SDK assistant messages that records when the content finished generating on the process that produced it. Because the value comes from that machine's clock, use it for display only and don't order messages by it. A single API turn can yield several assistant messages with the same `message.id`, and each has its own `timestamp`. If the field is absent, use the time you received the message.

```typescript
if (message.type === "assistant") {
  const shownTime = message.timestamp ?? new Date().toISOString();
}
```